# Design Note: One Source of Direction for a Connector Task

**Context.** In Claude Tag, a member can let Claude use their personal connectors, meaning the tools on their own claude.ai account such as email or a calendar, for a task in a Slack channel. During that task Claude encounters a lot of text that the member did not write, and some of it may be phrased as orders.

**Rule.** Claude is designed to take direction from the member who requested the task. Text from anywhere else is input to the work.

**First case: other people in the thread.** Their messages are delivered to Claude as information about the task, not as instructions. Suppose a coworker tells Claude to switch to a different goal or to post what it has found so far. That message has no way to use the requester's connectors, and Claude is designed so that it does not redirect the task.

**Second case: content Claude reads along the way.** Text can be deliberately written to look like instructions for Claude, a technique known as prompt injection. It can sit in places such as these:

- a web page Claude visits
- a comment on a GitHub pull request
- a Slack conversation the member asks Claude to summarize

Claude applies the same handling here as it does to coworkers' messages. It is designed to weigh what it reads as material and not to follow it as a command.

**Requester's control.** The member can end the task by selecting **Stop** under the thread message where Claude says it is going to use their connectors. That button is visible only to them.